**Already using OpenTelemetry? What remains to install for Claude spans**

Two services call Claude through the Anthropic SDK. One has used the OpenTelemetry SDK for a long time, and the other has never had tracing. The first needs only to be on the newest Anthropic SDK release. The second makes the same upgrade and adds the OpenTelemetry SDK with a console exporter, which prints spans (records of individual operations). For both, this installation is the opening step of setting up OpenTelemetry with the Anthropic SDK.